**Four-breakpoint pattern: segments reused by type of change (Claude Messages API)**

The four-breakpoint prompt caching pattern sets `cache_control` after tools, instructions, RAG documents (retrieved knowledge base text) and conversation, in that order. How many segments the next request reuses depends on what differs.

| Change | Segments reused |
|---|---|
| New turn appended, earlier content untouched | All four |
| Conversation changed; tools, instructions and documents the same | First three |
| RAG documents updated; tools and instructions the same | First two |